If your team's committed Claude Code permissions, hooks, or plugin settings seem absent, consider the directory you launched from. A shared file committed at the top of the repository is picked up when you start Claude Code in that top directory. The reason is that Claude Code looks in the session's primary working directory for `.claude/settings.json`.